**Q: Quick check before I clone anthropics/claude-for-financial-advisors: it's all just Markdown and JSON, right?**

Yes. The contributing guide for Anthropic's Claude for Financial Advisors plugin says, "Everything in this repo is Markdown and JSON." The Markdown side includes skills such as `skills/<skill-name>/SKILL.md`, agents in `agents/<name>.md` and provider files in `providers/<provider>/<job>.md`. On the JSON side are `.mcp.json`, where connectors are declared, along with `.claude-plugin/plugin.json` and `.claude-plugin/marketplace.json`. The README describes the plugin, which supplies workflows for Claude Cowork, as a set of skills written as plain instructions in those two formats.